"Where code meets court: AI at the legal-technical frontier" was a session at Code w/ Claude 2026. Its subject was the application of AI to patent law, a field that the session description presents as combining large-scale legal research with the technical understanding of new inventions. The session has its own page on claude.com, and a recording can be watched from there.